Whether zero falls inside the confidence interval decides how a hillclimb eval report (claude-api skill, state schema v2) labels a variant's change against a reference. Bounds of -0.04 and 0.12 contain zero, so the flag is false. Bounds of -0.30 and -0.10 exclude it, so the flag is true. The interval is a Wald interval over per-case deltas. `PairedDelta` holds its ends in `ci_lo` and `ci_hi` and the flag in `significant`.

```json
{ "mean": 0.04, "ci_lo": -0.04, "ci_hi": 0.12, "n": 40, "significant": false }
```